`config.json` is the file that holds `sdk_jwt`, `meeting_number` and `passcode` in a project built on the Zoom Meeting SDK for Windows. The `zoom-meeting-sdk-windows` skill, from the partner-built Zoom plugin for Claude, requires that this file be visible in Visual Studio's Solution Explorer and easy to edit directly from there. In the skill's words, developers "should never have to hunt for it in File Explorer".